**`autoAllowBashIfSandboxed` and repository settings in Claude Code**

`autoAllowBashIfSandboxed` controls auto-allow, which approves most sandboxed Bash commands with no prompt. Claude Code still applies a repository's value for this key, and the repository's deny entries, even when managed settings make it ignore other repository entries. That restriction exists on v2.1.285 or later, with `sandbox.enabled` at `true` plus `network.allowManagedDomainsOnly` at `true` or `allowUnsandboxedCommands` at `false`. To control auto-allow, set the key in the managed policy:

```json
{
  "sandbox": {
    "enabled": true,
    "allowUnsandboxedCommands": false,
    "autoAllowBashIfSandboxed": false
  }
}
```